`lam_vm_edr_extension_install_completed` is a telemetry event from Claude Desktop on 3P (third-party deployments). The app sends it each time the workspace VM reports that an endpoint security (EDR) package installed. It is exported at every value of `otlpDesktopLogLevel`, the key for the lowest level of the application's own events, except `off`, so it also appears at the default `error`. To leave it out, filter on the event name.